**Is there a way to make slide decks from inside Claude and find out later whether anyone looked at them?**

Yes. Pitch is a plugin in the Claude marketplace, listed at claude.com/marketplace/plugins/pitch, that covers both halves of that job. Its listing describes it as a way to "Create, edit, and share presentations, then see who engaged with them." You can produce a new deck, change it, share it with other people, and afterwards check who interacted with it, all through Claude. The listing page has an "Add to Claude" button for adding the plugin.